**Q: What triggers a DECLINE in `/ip-legal:invention-intake`?**

A fatal flag on one of the screens. The skill, part of the ip-legal plugin in Anthropic's claude-for-legal repository, lists these cases:

- The invention is barred by a disclosure over 12 months old, with no foreign rights concern.
- It is plainly obvious.
- It is plainly abstract under Alice, the US § 101 eligibility analysis.
- It falls outside the company's technology areas of interest.
- It is fundamentally undetectable, meaning you could not tell if a competitor infringed, and there is no trade-secret path.

DECLINE is one of three bottom-line verdicts, alongside PURSUE and INVESTIGATE, and the skill requires the reason for it to be stated clearly.